Ski-resort guests chat with an assistant whose system prompt holds the trail guide, a session UUID and a lift table built with `json.dumps()`. Caching is enabled, no call fails, and the bill hasn't moved.

Prompt caching in the Claude API is a prefix match: a changed byte anywhere in the prefix invalidates everything after it. The check in Python is one line:

```python
print(response.usage.cache_read_input_tokens)
```

That field counts tokens served from the cache. If it stays at zero over repeated requests that should share an identical prefix, a silent invalidator is at work. Such invalidators include `datetime.now()` or a UUID in the system prompt, `json.dumps()` without sorted keys, and a tool set that varies between requests. Here the developer takes the UUID out of the system prompt, sorts the keys when serializing the lift table, and sends the same tools on every call.